The Activity Feed of the Compliance API keeps Security posture attestation activities, the records of people attesting to security controls in claude.ai, under its 6-year retention. They stay readable after the attester leaves the organization or has their account deleted. Deleting the organization does not remove them from the feed either, but that organization's own keys stop working once it is deleted.